Two million input tokens and 200,000 output tokens cost $15 at base rates of $5 and $25 per million: $10 for input plus $5 for output. Sent through the Batch API, which takes 50% off input and output, that workload costs $7.50. With prompt caching, a million tokens cost $6.25 as a 5-minute cache write, $10 as a 1-hour cache write, and $0.50 as a cache read. This is the price schedule of the legacy model Claude Opus 4.7.